**What does Ambral's product do, and where does Claude come in?**

Ambral synthesizes signals from customer activity and interactions into AI-powered models of every account. As Anthropic's November 2025 article on YC startups described it, the system pinpoints who needs attention and why. It autonomously drives or recommends expansions, and it catches early signs of dissatisfaction to prevent churn, meaning the loss of customers. Claude played two roles there. Jack Stettner, Ambral's CTO and sole engineer as of November 2025, relied heavily on Claude Code for development, while the Claude Agent SDK powered the product itself.